**Call Handling in the Zoom Phone API**

Call Handling is a four-operation tag of the Zoom Phone API, and every path in it is scoped to one extension through `extensionId`. As listed in the Phone reference of the partner-built Zoom plugin in Anthropic's knowledge-work-plugins repository, `getCallHandling` reads an extension's settings. The three write operations also take a `settingType` segment: `addCallHandling` adds a setting, `updateCallHandling` updates one and `deleteCallHandling` deletes one.

```
GET    /phone/extension/{extensionId}/call_handling/settings
POST   /phone/extension/{extensionId}/call_handling/settings/{settingType}
PATCH  /phone/extension/{extensionId}/call_handling/settings/{settingType}
DELETE /phone/extension/{extensionId}/call_handling/settings/{settingType}
```